**Case study: four offices, one question about agents**

A logistics company runs AWS workloads in São Paulo, Cape Town, Tel Aviv, and the UAE. Each office wants to call Claude Haiku 4.5 through the Messages API on Claude in Amazon Bedrock (`bedrock-mantle`), and each is curious about Claude Managed Agents.

For the Messages API, the four regions look identical. `sa-east-1`, `af-south-1`, `il-central-1`, and `me-central-1` list just the Global endpoint type, which routes dynamically across all available regions. None of them lists a geographic inference profile (US, EU, JP, or AU) or "In-region only" routing, the direct single-region kind.

That makes global availability of the model the deciding check. Claude Haiku 4.5 passes. So would Claude Haiku 5.5, Claude Sonnet 5, Claude Sonnet 5.5, Claude Opus 4.7, Claude Opus 4.8, Claude Opus 5, Claude Opus 5.5, Claude Fable 5, and Claude Fable 5.1, the other nine models on the global endpoint.

For Claude Managed Agents, the offices diverge. Its 14 regions are `us-east-1`, `us-east-2`, `us-west-2`, `ca-central-1`, `sa-east-1`, `eu-central-1`, `eu-north-1`, `eu-west-1`, `eu-west-2`, `ap-northeast-1`, `ap-northeast-2`, `ap-south-1`, `ap-southeast-1`, and `ap-southeast-2`. São Paulo is among them. Cape Town, Tel Aviv, and the UAE are not.

The São Paulo team treats its pilot as a new integration. Managed Agents on Amazon Bedrock uses an endpoint, client, and setup of its own, and it comes with its own permission policy defaults. The team also reviews what is unavailable for Managed Agents on Bedrock directly, because the unsupported-feature list for `bedrock-mantle` does not describe it.